Predicting spatial proteomics from H&E histology slides is the job of a connector for Claude that appears in the Claude marketplace. The prediction fits a broader aim: using AI models to fill in biological readouts that are missing, working from the data a research team already holds. Both the models and the connector come from Strand AI.